An engineer's morning job pulls per-user Claude usage up to the current minute, and the last few hours always look thin and change on a rerun. The job calls the legacy Claude Enterprise report `GET /v1/organizations/analytics/user_usage_report` with a `read:analytics` key.

Each response includes `data_refreshed_at`, the RFC 3339 timestamp of the export that the response was served from. Data beyond that watermark is incomplete. For stable results, the job should set the `ending_at` query parameter to that value or earlier, for example by reading `data_refreshed_at` from one call and using it as `ending_at` in the next. The field is null when no export yet covers any part of the requested range, and `data` is then empty, which the job should not record as zero usage. A new integration should call `GET /v1/organizations/analytics/usage` instead.